**How to run one round of tool use with Claude in Python**

Tool use lets Claude request a function call from an application through the Messages API. One round takes five steps, shared between Claude and the application code.

1. **Send the user message together with the tool schema.** Pass a `tools` parameter to `client.messages.create()`. It accepts a list of JSON schemas, which describe the functions available for Claude to call, as in `tools=[get_current_datetime_schema]`, where that variable holds the schema for a function called `get_current_datetime`.

2. **Receive the multi-block assistant message.** If Claude decides to use the tool, the reply contains text plus tool use. Record the reply in the history whole rather than keeping only its text:

   ```python
   messages.append({
       "role": "assistant",
       "content": response.content
   })
   ```

   Here `response` is the value returned by the call in step 1, and `messages` is the list that holds the conversation.

3. **Extract the tool call information and execute the function.** This work belongs to your code. The ToolUse block, the entry in the reply that describes the call, holds instructions naming a tool and its parameters, and Claude's part ends with supplying them.

4. **Send the tool result back to Claude with the complete message history.** The history now includes the original user message and the full assistant message saved in step 2, with its text block and its tool use block both present.

5. **Receive the final response from Claude.**

Every step calls for careful handling of the message structure, because conversation continuity depends on it.